**The Agent Loop on Claude Haiku 5.5: Four Places Where Assumptions Change**

An agent loop sends a conversation to the model, acts on the reply, appends the outcome and sends the conversation again. A loop written for Claude Haiku 4.5 carries assumptions at each stage, and Claude Haiku 5.5 changes several of them.

**Configuring thought.** Claude Haiku 4.5 offers manual extended thinking, set with `budget_tokens`, and has no `effort` parameter. Claude Haiku 5.5 thinks adaptively and in no other mode. A leftover `budget_tokens` earns a 400, and the control to reach for is `effort`, which spans `low` through `max` and defaults to `medium`.

**Declaring tools.** An agent that operates a computer needs the `computer_toolset_20260801` toolset when it runs Claude Haiku 5.5 on the Claude API or on Google Cloud. This is a breaking change for computer-use code written for Claude Haiku 4.5.

**Maintaining history.** Loops may replay the model's earlier thinking blocks along with the rest of the conversation. Under preserved thinking on Claude Haiku 5.5, editing earlier turns invalidates those replayed blocks. Look for code that rewrites old messages between iterations, for example to shorten them, since it triggers this rule.

**Reading the reply.** A response from Claude Haiku 5.5 may carry `stop_reason: "refusal"`, returned by its safety classifiers. No server-side fallback exists for this model, so the platform won't hand the request to another model on the loop's behalf. The loop needs its own branch for that stop reason, such as ending the task and reporting it to the caller.